The Wix plugin for Claude ships with a built-in MCP (Model Context Protocol) server. That server is the part of the plugin that connects to Wix's platform. Its Claude marketplace listing names three kinds of work that the connection serves: direct site management, eCommerce operations and CMS (content management system) operations. The server is included along with the plugin's skills for Wix development.